**A replacement setup token**

A replacement setup token for a Claude Enterprise MCP tunnel is created by an Owner (Owner or Primary Owner) under **Setup tokens** on that same tunnel's page, reached from **Organization settings > Tunnels** in claude.ai. Ask for one when the token is missing or setup failed with it. Should the new token fail the same way, contact your Anthropic account team. Setup doesn't run at all if the certificate option is your own server certificate, which `kubectl apply` requires. Research preview tunnels need release 3.0.0 or later.